A direct-provider deployment of Claude for M365 authenticates against Amazon Bedrock, Google Cloud Vertex AI, Microsoft Foundry, or an LLM gateway. The audit trail it sends to your OpenTelemetry collector contains prompts, tool inputs and outputs, and document URLs. It has no Claude user identity unless members sign in through the Enterprise Admin Console. One way to tie those spans to a person is a per-user attribute, such as `enduser.id`, set in the `otlp_resource_attributes` configuration key.